A chess-commentary service on Claude Opus 4.6 caps responses tightly to keep move summaries short. When the developer gives the model generous room to reason about each position first, every request is rejected.

The Claude API's extended thinking on Claude Opus 4.6 and earlier models uses `budget_tokens` for the thinking allowance, and that number must be less than `max_tokens`. A budget of 10000 against a cap of 1000 breaks the rule and returns an error:

```
# Wrong: budget_tokens must be < max_tokens
thinking: budget_tokens=10000, max_tokens=1000  -> Error!

# Correct
thinking: budget_tokens=10000, max_tokens=16000
```

Raising `max_tokens` to 16000 makes the same budget valid, as would lowering the budget below the cap. The rule belongs to these older models; on Claude Opus 5.5, `{type: "enabled", budget_tokens: N}` itself returns a 400.